A helper function that accepts headers or a URL taken from a raw or streaming response may be annotated with `httpx.Headers` or `httpx.URL`. On `anthropic` Python SDK 1.x those annotations, along with any `isinstance` test against them or against `httpx.Response`, should name the `httpx2` equivalents, since the SDK now builds on that fork of `httpx`. The body of the helper needs no change because the attributes match. The properties that now return `httpx2` types are `.http_response`, `.headers` and `.url`.